# Decision guide: Claude Code behind a gateway or a cloud provider

An administrator rolling out Claude Code through a gateway, Bedrock, Vertex or Foundry can work through four questions. Each answer depends on the installed version.

**Should the `/model` picker list the gateway's models?**
This applies when `ANTHROPIC_BASE_URL` points at an Anthropic-compatible gateway. Version 2.1.126 (May 1, 2026) made the picker list models from the gateway's `/v1/models` endpoint.

| Version | Gateway model discovery |
|---|---|
| 2.1.126 to 2.1.128 | Automatic |
| 2.1.129 (May 6, 2026) | Became opt-in through `CLAUDE_CODE_ENABLE_GATEWAY_MODEL_DISCOVERY=1` |

Set the variable on 2.1.129 or later if the list is wanted, and leave it unset otherwise.

**Is a particular Bedrock service tier needed?**
Use `ANTHROPIC_BEDROCK_SERVICE_TIER`, added in 2.1.122 (April 28, 2026). It accepts `default`, `flex` or `priority`, and Claude Code sends the choice as the `X-Amzn-Bedrock-Service-Tier` header. The variable is specific to Bedrock.

**Is the deployment host-managed?**
A host-managed deployment is one that uses `CLAUDE_CODE_PROVIDER_MANAGED_BY_HOST`. Before 2.1.126, such deployments automatically disabled analytics on Bedrock, Vertex and Foundry. That release ended the automatic disabling, so it should not be assumed on later versions.

**Does policy rely on `allowManagedDomainsOnly` or `allowManagedReadPathsOnly`?**
If so, and several managed-settings sources are in play, require 2.1.126 or later. That release carried a security fix: both settings had been ignored when a higher-priority managed-settings source lacked a `sandbox` block.